**How do I pull out only the controls that pass because we accepted the risk? Compliance API, Security posture endpoint, Python.**

Filter on `status`, because `rating` is `passed` for these just as it is for ordinary passes. An Accepted risk attestation that is in effect gives a manual control `attested_accepted_risk`, and gives an automatic control with a failing check `failed_check_accepted_risk`. Both cases show the `attestation` object.

```python
# posture is the parsed JSON response
RISK = {"attested_accepted_risk", "failed_check_accepted_risk"}
accepted = [c for c in posture["controls"] if c["status"] in RISK]
```

One case falls outside this filter. If the automatic check passes on the value that was accepted, the control keeps the check's own `status`, is rated `passed`, and has a `null` `attestation`.